Kofi's journal mixes notes from his landscaping business with entries about weekend fishing trips. He would like Claude's help with the business, and the fishing entries have nothing to do with that. He also wants to be able to check afterward what Claude asked for.

His journal lives in solstone, a personal journal platform, and the listing for the solstone connector for Claude addresses each point. According to solstone, the user chooses what Claude can see, which may be all of the journal or just parts of it, so Kofi can share only some parts. The listing says that every request Claude makes shows up in the journal, which gives him a record to read. It also says he can disconnect at any time, for example once the busy season ends.